**What stopped delaying the first frame**

The first frame, meaning the first screen shown at launch, no longer has to wait for sandbox setup or for setup of MCP, the Model Context Protocol. Previously those two steps held it up. Anthropic's changelog gives the removal of that wait as the reason startup is faster in its command-line tool, the Claude Code CLI.